**On Bedrock, do I just paste the MCP server's URL like in the Claude API examples?**

Not there. The MCP (Model Context Protocol) connector for Claude Managed Agents is in beta on Amazon Bedrock, with two differences from the other platforms. First, AgentCore Gateways replace MCP server URLs, so a Claude API example with a `url` such as `https://api.githubcopilot.com/mcp/` isn't the pattern to copy. Second, the default permission policy differs. Elsewhere, an MCP toolset defaults to `always_ask`, which requires user approval before each tool call, and you shouldn't assume that default on Bedrock. Read the Claude Managed Agents for Amazon Bedrock guide before you configure MCP there.